A volunteer who maintains a popular image library worries that an automated review might post what it finds publicly, or notify someone, before he has a fix ready. In the attack surface analysis of the Claude Security plugin for Claude Code, the agents are told to publish and report nothing. Disclosure is left to the user.

The analysis writes its results as files into `CLAUDE-SECURITY-<timestamp>/`, in the folder where Claude Code was started, and `CLAUDE-SECURITY-RESULTS.md` is the one to read. Whether to tell anyone, whom to tell and when are his decisions. If a confirmed finding affects the people who use his library, he has to make that disclosure himself, because the agents are told not to make it.